**What has Canto's CEO admitted the company hasn't solved yet with its Claude agents?**

Governance, guardrails, and security. Wain Kellum, CEO of the digital asset management company Canto, named those three as open questions in Anthropic's "Voice of the CEO" customer interview. He gave two reasons. First, Canto's Claude-based agents are making real decisions, so the company needs to know which guardrails apply to them and who owns those guardrails. Second, an agent that has access to Canto's systems and data is, in Kellum's words, "a new attack surface." He described all three as work still in progress at the time of the interview.